Avoiding a situation where ten teams each built a different way to ask an AI a question was a goal at the fund administrator Alter Domus. The company wanted a single platform that it could govern properly while getting out of people's way quickly enough that they would actually use it, and Claude provided that. This account comes from Wilson Tsai, Alter Domus's Head of Data & AI Engineering, as quoted in Anthropic's case study.